# Support ticket: "Where is streaming in the PHP tool runner?"

**Customer writes:** Our backend calls Claude through `$client->beta->messages->toolRunner(...)` in PHP. We'd like users to see the answer appear gradually. We also have a Rust service and a Node service that could own this endpoint. Which option do we set?

**Reply:**

There isn't one to set in PHP. The tool runner, the beta SDK helper that runs your tools when Claude calls them, has a streaming mode that processes each turn's response incrementally, but the PHP runner does not currently offer it. The Rust service won't get you there through a runner either: the Rust SDK has no tool runner at all, and Rust code uses the manual loop, handling tool calls and tool results itself.

Your Node service can do it with the TypeScript SDK. Add `stream: true` when creating the runner (`calculateSumTool` stands in for one of your tools):

```typescript
const client = new Anthropic();

const runner = client.beta.messages.toolRunner({
  model: "claude-opus-5-6",
  max_tokens: 1024,
  messages: [{ role: "user", content: "What is 15 + 27?" }],
  tools: [calculateSumTool],
  stream: true
});

for await (const messageStream of runner) {
  for await (const event of messageStream) {
    console.log("event:", event);
  }
  console.log("message:", await messageStream.finalMessage());
}

console.log(await runner);
```

Three points for whoever picks this up:

- `messageStream` is a `BetaMessageStream`. It is iterable too, so the events need their own `for await`.
- `finalMessage()` supplies the accumulated message, and the call has to be awaited.
- The closing statement awaits the runner object itself. If your team has seen Python samples, those finish with `runner.until_done()` at this position; the TypeScript form is `await runner`.